Names, trust policies and permissions all have to be right when you rebuild deleted IAM roles for a customer-owned Amazon S3 bucket in the Enterprise Frontier Safeguards (EFS) beta without CloudFormation or Terraform. Reuse the earlier role names. The policies and permissions come from a file you were given during setup, and if it's gone, your Anthropic account team is the place to turn. That file came from the **Connect storage** dialog.